Chatbase acted as its own first customer, and in doing so the team discovered that AI could handle routine inquiries and also surface insights about customer sentiment and product feedback. In Anthropic's case study on the Claude-powered platform, founder Yasser Elsaid said, "The AI can summarize exactly what customers want, what parts of the product they dislike, and how their sentiment changes over time."